A freelance automation consultant builds workflows in n8n for a bakery client. An outside service needs to send notifications to one of those workflows, so it needs a public address that does not keep changing. The client also has a storefront and a separate ordering service and wants both reachable under a single domain name.

Both requests appear on the ngrok plugin's listing in the Claude marketplace. It says a user can ask Claude to "give a webhook or n8n workflow a stable free public URL," where a webhook is an address that receives calls from another service. The listing also says a user can ask Claude to "route two services on one domain." After adding the plugin, the consultant can make each request in plain words, first for the workflow's URL and then for the shared domain.